Two engineers at a logistics company are dividing up work on in-app Zoom calls for their Electron dispatch console. One owns the server and the other owns the desktop client, and they need to agree on who does what before a dispatcher lands in a meeting.

The Electron Meeting Embed use case in the Zoom plugin, a partner-built Claude plugin in the anthropics/knowledge-work-plugins repository, sets out a typical flow whose first three steps settle this. First, the backend signs a short-lived Meeting SDK JWT, the signed token for Zoom's Meeting SDK. Second, the Electron app initializes the SDK and authenticates. Third, the app joins or starts the meeting and binds controllers.

Signing therefore goes to the server engineer, and the token should be short-lived. Initialization, authentication, joining or starting, and binding controllers all happen in the Electron app, in that order.